Halfway through improving a Claude-powered podcast summarizer, a developer's laptop restarts. Her notes on which prompt versions she had tried existed only in a chat window, and she has to reconstruct them from memory.

The `/claude-api hillclimb` workflow avoids this by keeping its state on disk. The loop, which changes the app and reruns a fixed eval, spans multiple rounds and possibly multiple sessions. Saved files let it survive interruption and let the user see the history. When starting fresh, the default working directory is `.claude/hillclimb/<flow-name>/`, where the flow name identifies what is being tuned. Hers might be:

```
.claude/hillclimb/podcast-summary/
```

That path is a reasonable default and not a requirement. The directory can go wherever fits her repository.